Rob Murphy, CMO of Impel, sees the company's internal work with Claude as a mirror of Impel's own pitch to dealers. In Anthropic's customer story he said, "Our entire business is about bringing highly specialized vertical AI solutions to dealers and OEMs." He added: "The things we've done with Anthropic's models and tools have delivered the same impact that we have with dealers: making the employee experience better, driving business results, and improving relationships with our customers."